**Where each ID goes in Managed Agents calls (Claude PHP SDK)**

Several session-related methods of Claude Managed Agents, which the PHP SDK exposes under `$client->beta`, take more than one identifier, and the session ID does not always sit in the same position. Three IDs are involved: the session ID (such as `sesn_abc123`), the ID of an uploaded file, and the ID of a resource, meaning something attached to a session, such as a file.

When a file is added to a session that is already open, the session ID leads and the file ID is named:

```php
$resource = $client->beta->sessions->resources->add(
    $session->id,
    type: 'file',
    fileID: $file->id,
);
```

The object that comes back carries a new identifier with the `sesrsc_` prefix, such as "sesrsc_01ABC...". Detaching uses that resource ID and reverses the order: the resource is positional, and the session moves to the named argument `sessionID:`.

```php
$client->beta->sessions->resources->delete($resource->id, sessionID: $session->id);
```

Listing a session's files puts the session ID under a third name, `scopeID`. This call belongs to `$client->beta->files`, and its `betas` array holds `managed-agents-2026-04-01`.

```php
$files = $client->beta->files->list(
    scopeID: 'sesn_abc123',
    betas: ['managed-agents-2026-04-01'],
);
```

Removing the whole session is the simplest case, with the session ID as the single argument:

```php
$client->beta->sessions->delete($session->id);
```

| Goal | Positional argument | Session ID appears as |
|---|---|---|
| Attach a file | session ID | first argument |
| Detach a resource | resource ID | `sessionID:` |
| List session files | none | `scopeID:` |
| Delete the session | session ID | only argument |